A site reliability engineer at a weather-data startup registered a bucket with the Claude API yesterday, and it is still pending. He wants it checked and ready, and he is thinking of rerunning the same call every night as a health test.

The first goal is met by Activate External Storage, part of the Claude API's External Storage beta for buckets in an organization's own cloud account:

```
POST /v1/organizations/external_storage/{external_storage_id}/activate
```

For pending External Storage, this call verifies it and makes it available. The nightly idea would not work. Storage that is already available, active or draining comes back unchanged, and no check is run on it. Once his bucket has left the pending state, calling activate again tells him nothing about whether it would still pass verification.